**Where MIP labels appear in the Compliance API**

MIP labels, short for Microsoft Purview sensitivity labels, were added to the Claude Compliance API on December 9, 2026, in beta for Claude Enterprise organizations. The Activity Feed began showing the labels of files that members upload to a chat or to a project. The file metadata endpoint and the chat messages endpoint also became able to return them, for files in chats.